Seeing each turn and each tool call of a hosted Python Claude Agent SDK agent takes configuration only, because the SDK already produces an OpenTelemetry span for them. The Claude Cookbook recipe "Hosting your agent" leaves its server code, `server.py`, untouched and adds two values to the deployment's environment on Docker, Modal or Kubernetes:

```bash
OTEL_EXPORTER_OTLP_ENDPOINT=http://your-collector:4317
OTEL_SERVICE_NAME=research-agent
```

The collector's address belongs in `OTEL_EXPORTER_OTLP_ENDPOINT`, and the service's name belongs in `OTEL_SERVICE_NAME`.